A Chatbot running inside the Zoom Team Chat client uses APIs to send its messages, to edit one, and to delete one, along with the Link Unfurls API. All four are associated with a single classic OAuth scope, `imchat:bot`, which exists to enable a Chatbot within that client. Developers can find the mapping in the Zoom plugin for Claude, in the anthropics/knowledge-work-plugins repository, whose oauth skill includes the reference file `classic-scopes.md`.